**Q: Haiku has the lowest price, so shouldn't I just move my whole agent to it and be done?**

Only if it passes your eval. In the Claude Cookbook cost optimization guide (August 9, 2026), Haiku was indeed the cheapest option for a Claude API insurance claims adjudication agent, at about $0.02 per task ($0.0200 and $0.0189 over two trials). It also scored 7/10 and 4/10 on the ten-claim eval, a 55% pass rate against a quality bar of 10/10, which made it underpowered for deciding those claims by itself. Sonnet at medium effort held 10/10 at about $0.05 per task on the same eval. The result concerns that judgment-heavy task; mechanical execution steps inside a decomposed workflow are often a good fit for Haiku.